Client inquiries that once went to voicemail or a competitor became revenue at one Senior Helpers franchise, a private pay home care agency. Its biweekly revenue climbed from $96K to $130K, a 35% increase, within six months, according to an Anthropic customer case study. The stated reason is that every inquiry got an immediate response, even after hours, once the agency had deployed Zingage, the home care agent platform built on Claude.